HTTP headers and other raw response data are reachable in the Anthropic TypeScript SDK if you chain one more method onto the call before awaiting it. Most SDK methods return a promise that can deliver the underlying `Response` object from `fetch()`. That promise is an `APIPromise`, and the methods to call on it are `.withResponse()` and `.asResponse()`. With either, an error status results in a thrown `APIError`.

```typescript
const client = new Anthropic();

const { response: raw } = await client.messages
  .create({
    max_tokens: 1024,
    messages: [{ role: "user", content: "Hello, Claude" }],
    model: "claude-opus-5-6"
  })
  .withResponse();
console.log(raw.headers.get("request-id"));
```